Re-enabling a disabled customer-managed encryption key (CMEK), or restoring Anthropic's access to it, gives Claude access again to the data that the key protects. The recovery has two limits. First, requests that failed while the key was disabled aren't retried. Second, disabling the key doesn't pause retention periods, so they keep running throughout the time the key is off.